Having already written several custom tools for a travel-planning app that runs Claude on Google Cloud's Vertex AI, a backend engineer knows the usual pattern: he supplies the implementation behind each tool. Now he wants Claude to look things up online, and he has set aside a week to write a function that sends queries and collects result pages.

That function is unnecessary. Claude's built-in web search tool differs from other tools, where the developer must provide the implementation. With this tool, Claude handles the entire search process automatically, and the developer supplies only a simple schema to enable it. In Python:

```python
web_search_schema = {
    "type": "web_search_20250305",
    "name": "web_search",
    "max_uses": 5
}
```

He includes `web_search_schema` in his tools list and writes no search code of his own.